**Why Juno reads symptoms from conversation**

Pattern detection in chronic illness depends on data that is hard to collect. People with these conditions often manage several symptoms a day, many of them correlated with environmental factors, so finding what drives a flare-up means tracking everything. The Claude customer case study on Juno identifies two obstacles. Most people won't keep a manual log, and they tend to be less than fully candid with the professionals meant to help them, omitting whatever feels embarrassing or beside the point. The result is that the people who would gain most from pattern detection are often the least likely to produce the data it requires.

Marshall Gould, co-founder and CEO of Juno, argues that the affected population is large and easy to overlook. "A lot of people treat this as a minority community, when in fact one in three adults live with a chronic condition," he said. He added that many of them look fine on the outside. Gould and his co-founder both live with chronic conditions.

Juno is an AI health assistant built for this group, and its voice and text agents run on Claude. Users tell it how they feel each day, and it combines those conversations with the medical history and biometrics they bring in to produce symptom patterns and doctor-ready summaries.

Its answer to the abandoned log is automatic symptom tracking, built with Claude Haiku. Recording a symptom as a five out of ten, with a time and a probable cause, is the kind of structured chore that patients tend to drop. Juno takes that information from the conversation instead. It learns each person's baseline way of speaking and infers how bad a day is from the words they use.